A physician joining a trial as a sub-investigator is handed a form about his finances and assumes it only applies to the lead doctor. The conflict-of-interest policy in Anthropic's clinical-trial-protocol skill, found in the life-sciences repository, says otherwise. It follows 21 CFR Part 54, titled Financial Disclosure by Clinical Investigators, and states that all investigators and sub-investigators disclose financial interests. The skill lays out the process in order. Investigators complete a financial disclosure form annually and again at study completion, then submit it to the sponsor. The sponsor maintains the disclosure records and submits them to the FDA with the marketing application. Under this policy, the sub-investigator also has to disclose his financial interests.